**Removed or merely deprecated: where does `budget_tokens` stand?**

*Auditing a large codebase before a model upgrade. Need to know on which Claude models `budget_tokens` breaks a request and on which it's only discouraged.*

In the Claude API, `budget_tokens` is the parameter that sets a fixed token budget for extended thinking. Its status across these models falls into two groups:

- **Removed:** Fable / Mythos 5/5.1/5.2, Opus 4.7+ and Sonnet 5+. A request that sends it gets a 400 error.
- **Deprecated:** Opus 4.6 and Sonnet 4.6.

Any call site moving to Opus 4.7 or later, Sonnet 5 or later, or those Fable and Mythos versions must drop the parameter. Claude Haiku 5.5 also answers `budget_tokens` with a 400. For both groups in the list, the recommended replacement is adaptive thinking, `thinking: { type: "adaptive" }`.